**Q: I've always swapped the system prompt between Messages API requests. Now I'm on the Claude SDK message thread helper, and it refuses my turn after I update `system`. Why?**

A message thread (beta `message-threads-2026-08-12`) keeps `system` and `tools` from the request that created it. Once the thread has a response, the helper refuses any turn that changes either one. The API also rejects a change to any fixed field, with the error code `thread_fingerprint_mismatch`.

You have two ways to change such a field. Start a new thread from `thread.params`, which holds the helper's fields and full conversation. Or copy the thread with `thread.fork()` and update the fork before its first turn. Forks keep thinking blocks, so when changing `system` or `tools` on a model with preserved thinking, use the params and leave those blocks out.